**`client.beta.agents.archive`: effects on the agent and its sessions**

`client.beta.agents.archive` makes a Claude Managed Agents (beta) agent read-only, and the change cannot be undone. New sessions can't reference an archived agent, while sessions that already exist continue to run. Updates to it are rejected by the API. In Python:

```python
archived = client.beta.agents.archive(agent.id)

print(f"Archived at: {archived.archived_at.isoformat()}")
```

The response holds the archive timestamp in `archived_at`, which is `archivedAt` in Java and PHP and `ArchivedAt` in C# and Go.